**Several IAM roles with a hex string in the middle of their names showed up after our EFS deploy. What are they?**

Those are the roles that Anthropic assumes to work with your customer-held Amazon S3 bucket for Enterprise Frontier Safeguards (EFS). The hex string is the stack's RoleDigest, a 20-character parameter that makes the role names unique to this stack. The suffix tells you the job:

| Role name | Job |
|---|---|
| `anthropic-efs-${RoleDigest}-ingest` | writing |
| `anthropic-efs-${RoleDigest}-read` | reading |
| `anthropic-efs-${RoleDigest}-maintenance` | maintenance |
| `anthropic-efs-${RoleDigest}-media-erasure` | erasing media |
| `anthropic-efs-${RoleDigest}-verify` | "Test setup" and later checks |

These five are part of a set of seven, and every CloudFormation stack creates all seven whether they are used or not. Anthropic can't find the roles if RoleDigest has the wrong value.